**Q: Security asked me to inventory where our MCP tunnel secrets physically live. We run both Helm and Compose. Where do I look?**

With MCP tunnels on Claude Platform (research preview), the location depends on the deployment and on how it was set up.

**Helm** keeps credentials in Kubernetes Secrets. With programmatic access, there is one Secret named after the release. Without it, you created `mcp-tunnel-token` and `mcp-tunnel-cert` yourself.

**Docker Compose** stores private keys and certificates in `data/`. The tunnel token is in `data/tunnel-token` under the programmatic flow, or in your shell environment under the manual flow. Neither `config/` nor `docker-compose.yaml` holds secrets.

Wherever they sit, private keys and tunnel tokens need protection at rest, so apply your organization's secrets-management practices to each of them.